**Same agent, tighter network, new failure**

A baseball statistics assistant ran fine while its cloud environment had `unrestricted` networking. After the team switched to `limited` networking, creating a session returns a 400 error, although nobody touched the agent.

Claude Managed Agents (beta header `managed-agents-2026-04-01`) runs an extra check in a cloud environment with `limited` networking. Session create and session update compare the `allowed_domains` of an enabled `web_search` or `web_fetch` tool with the environment's `allowed_hosts`, and fail if an entry is not within it. Self-hosted environments and `unrestricted` networking do not limit these tools.

The two lists match differently. A tool entry covers its subdomains, but an `allowed_hosts` entry matches one exact host unless it starts with `*.`. The tool entry `stats.example.com` is not within `["example.com"]`, but it is within `["stats.example.com"]` or `["*.example.com"]`. Add the host to `allowed_hosts`, or remove the entry from `allowed_domains`.